Skills kept in a folder outside your current project can still be brought into a single Claude Code session. Arrange them as `.claude/skills/<skill-name>/SKILL.md` inside that folder, then hand the folder's path to Claude Code at launch. The skills are available for that session, as long as the `project` setting source (enabled by default) is on. The command-line flag that does this is `--add-dir`, and the location is called an additional directory.